**Q: Two Zoom Phone calls I can't find scopes for: adding BYOC numbers, and updating the unassigned numbers at a site. What are they?**

Both sit under Phone Numbers in the granular OAuth scopes reference that ships with the Zoom plugin in Anthropic's knowledge-work-plugins repository. "Add BYOC phone numbers" uses `phone:write:byo_carrier_number`; the scope says `byo_carrier` where the endpoint name says BYOC. "Update a site's unassigned phone numbers" uses `phone:update:site_number`. Each is listed with an `:admin` and a `:master` suffix:

```
phone:write:byo_carrier_number:admin
phone:write:byo_carrier_number:master
phone:update:site_number:admin
phone:update:site_number:master
```

The site scope is separate from `phone:update:number`, which goes with the Update a phone number endpoint.